**Two separate controls: which version, and for whom**

A plugin in a Claude Enterprise organization is governed by two settings that the Plugins API keeps apart. The *served version* decides which files members receive. The *installation setting* decides which members can use the plugin at all. Both are changed with an Enterprise Admin API key, and the `write:plugins` scope covers the writes.

The served version changes through `POST /v1/organizations/plugins/{plugin_id}`. A body of `{"served_version_id": "<the new version's ID>"}` promotes a build, and the same body with an earlier ID rolls back. Neither request touches availability. A plugin created through the API inherits the default installation setting of its marketplace, and that default is `not_available` unless someone has set one. A freshly created plugin can therefore have a served version that no member can use.

Availability can be opened at two levels. At the group level, an administrator finds the group's `rbac_group_` ID with `GET /v1/organizations/rbac_groups`, a call that requires `read:rbac_groups`, and posts a value such as `auto_install` to `/v1/organizations/plugins/{plugin_id}/installation_settings/{target}` with that ID as `{target}`. So long as the organization-wide value remains `not_available`, the plugin reaches only that group's members.

At the organization level, the target is `"organization"`. In the Python SDK:

```python
client = anthropic.Anthropic()

setting = client.organization.plugins.installation_settings.update(
    "organization",
    plugin_id="plugin_01Hq3vX8kZcN2mB7pR4tY9wL",
    installation_preference="required",
)
```

The returned setting carries `plugin_id` and `installation_preference`. Once this value is set, the plugin no longer inherits the marketplace default. Removing the organization-wide setting restores the inheritance.